Streaming fits any Claude API request whose output a user is waiting to read. A request that is not streamed makes the reader wait for the last piece of output; a streamed one lets reading begin at the first visible piece. Streaming has a limit, though: on its own it does not fill the thinking phase. If the model thinks before it answers, the stream can still begin with seconds in which nothing appears, and closing that gap takes a separate measure such as the thinking `display` field.